**Quickest way to stop Claude from using any skills at all in Claude Code?**

Deny the Skill tool. Open `/permissions` and add one entry to the deny rules:

```text
# Add to deny rules:
Skill
```

Claude invokes skills through the Skill tool, so a deny rule containing the bare word `Skill`, with no name in parentheses, disables all of them for Claude at once. If that turns out to be broader than you want, a rule that names a skill, such as `Skill(deploy *)`, denies only what it matches and leaves the remaining skills available.